**I've been handed a ticket that says "make the Claude integration faster." How should I break it into tasks?**

Split it into three, one for each main way of reducing Claude's response latency:

1. **Model.** Pick the one that fits your speed and quality needs. Claude Haiku 5.5 (`claude-haiku-5-5`) has the fastest response times.
2. **Tokens.** Shorten both the input prompt and the expected output while keeping performance high. Fewer tokens to process and generate means a faster response.
3. **Streaming.** Have the response start arriving before it's complete, which can significantly improve how responsive the app feels.

One precondition applies to all three: get the prompt working well without constraints first, because cutting latency too early can hide what top performance looks like.